`getUserFriendlyError(error)` is an example JavaScript function in the common-errors troubleshooting reference of the rest-api skill in the partner-built Zoom plugin, kept in the GitHub repository anthropics/knowledge-work-plugins. It illustrates one of the reference's error-handling best practices: showing user-friendly error messages. The function looks up `error.code` in an `errorMap` object, and any unmapped code gets a generic fallback message.

```javascript
function getUserFriendlyError(error) {
  const errorMap = {
    1001: 'User not found. Please check the email address.',
    300: 'Invalid request. Please check your input.',
    201: 'Your session has expired. Please sign in again.',
    4700: 'Permission denied. Please contact your administrator.',
    200: 'Too many requests. Please try again in a few moments.'
  };
  
  return errorMap[error.code] || 'An unexpected error occurred. Please try again.';
}
```